`ccr_session_deleted` is a Compliance API activity type that records the deletion of a Claude Code session, a session being one coding interaction with Claude. It is returned in the feed at `GET /v1/compliance/activities`. The `session_id` string, for example "cse_01HX...", identifies the session that was deleted.

```json
{
  "type": "ccr_session_deleted",
  "session_id": "cse_01HX..."
}
```